A company using Claude centralized management, an Enterprise plan beta, may want to pull an existing organization under its parent organization. The route depends on the type. For a Team plan or Claude Platform organization on one of the parent's verified domains, a parent owner or admin can do it without help, unless the Platform organization came from the AWS or Azure marketplace. For Claude Enterprise organizations, the account team has to be contacted. The self-serve control is "Invite", under Merge organizations on the Organizations page at admin.claude.com, the same page that shows each child organization's type and ID.